**Decision Guide: Matching Your Role and Question to Anthropic's Semiconductor Webinar**

Two checks show whether Anthropic's webinar "Claude Code for Semiconductor Teams" fits what you need: your role and your question.

**First, check your role.** Anthropic made the session specifically for engineers and leadership in semiconductors. You are in the intended audience if you work in design, verification or physical implementation, or if you drive AI innovation across your organization.

**Second, check your question against the stated topics.**

- If you want to know how Claude Code's work differs from autocomplete, the webinar shows what "project-level task execution" looks like in practice for hardware design workflows. Anthropic describes it as "a step change beyond line-level autocomplete."
- If you already have an engineering environment and want Claude Code to work within it, the session explains integration using MCP (Model Context Protocol) servers.
- If you are assessing what Claude can do in this field, the agenda includes where its capabilities stand for semiconductor use cases and what is on the roadmap.
- If you want to learn what other teams are doing, Anthropic says that leading hardware and software engineering teams are going past autocomplete to build AI-native semiconductor workflows. By Anthropic's description, such workflows compress software development life cycle (SDLC) timelines and speed up manufacturing R&D.